**How to run Simple Chat App and find its frontend code**

These steps start Simple Chat App, the minimal Claude Agent SDK chat demo in the GitHub repository anthropics/claude-agent-sdk-demos. Its README lists two prerequisites: Node.js 18+ and Claude Agent SDK credentials, supplied through the `ANTHROPIC_API_KEY` environment variable.

1. From the repository, enter the demo's directory, install the dependencies and start development mode:

```bash
cd simple-chatapp
npm install
npm run dev
```

2. Expect two servers from that last command. The backend server starts on http://localhost:3001, and the Vite dev server starts on http://localhost:5173.

3. Open http://localhost:5173 in a browser. That is the address to visit to use the app.

4. To change the interface, work in the `client/` directory, which holds the React frontend. `App.tsx` is the main app component. The left sidebar with the list of chats is `components/ChatList.tsx`, and the main chat interface is `components/ChatWindow.tsx`. The WebSocket hook is `hooks/useWebSocket.ts`.

The two halves of the project rely on different development tools. On the frontend, Vite provides development with hot reload. On the backend, tsx executes the TypeScript.